**Why not one letter, or one word, at a time?**

Over lunch, two engineers who build on Claude argue about how text should be cut up for a language model. Wei favors single letters for simplicity, and Amara favors whole words for brevity.

One sentence shows the trade-off. Tokens are the chunks of text, each with a numerical ID, that a model processes. Take "The tokenizer rocks." under three different tokenizers:

- One token per character costs 20 tokens, which is slow and expensive.
- One token per word costs only 4 tokens, but the model must learn a huge vocabulary to know niche words like "tokenizer".
- One token per word or subword costs 5 tokens.

```
[The] [ token] [izer] [ rocks] [.]
```

The third option adds a single token to Amara's count while needing fewer specialized words in the vocabulary. Most public tokenizers aim for that middle ground.